Moving Enterprise users off the classic side panel of the Claude in Chrome extension takes two settings and an installation. Cowork in the cloud is enabled under Organization settings > Cowork, **Enable for your team** is switched on under Organization settings > Claude in Chrome, and the extension reaches browsers through Chrome management tools or the Chrome Web Store. The result is the Cowork side panel, a Claude Cowork session in the browser. It can't be set up where the HIPAA configuration covers Claude Code (local mode) and Cowork (local mode), since cloud Cowork is unavailable there.